The `dd-checklist` command, part of the private-equity plugin in Anthropic's anthropics/financial-services repository, directs Claude to load a skill that is also called `dd-checklist`. With that skill loaded, Claude is told to produce a due diligence checklist that is comprehensive, tailored to the sector, and equipped with status tracking. The instruction in the command file is a single sentence:

```
Load the `dd-checklist` skill and generate a comprehensive, sector-tailored due diligence checklist with status tracking.
```